# Questions and answers: where the fraud-detection skill's Medicaid data comes from

These answers follow REFERENCE-DATA.md for the fraud-detection skill in Anthropic's `anthropics/healthcare` repository. Labels such as D3 name the skill's detectors, its deterministic claim checks.

**What fills the `state_medicaid_exclusions` table?**
The `opensanctions-medicaid` source kind does. It iterates over `states[]`, fetches `https://data.opensanctions.org/datasets/latest/us_<st>_med_exclusions/targets.simple.csv` for each state, and unions the results for detector D3. OpenSanctions normalizes about 30 state Medicaid sanction and termination lists into this feed.

**Is Medicaid pharmacy data part of the bulk `SOURCES` list?**
No. Pharmacy and utilization data is fetched on demand, detector by detector.

**Does data.medicaid.gov have the same catalog format as data.cms.gov?**
It does not. data.cms.gov has a DCAT catalog, while data.medicaid.gov has a DKAN catalog at `https://data.medicaid.gov/api/1/…`. Both are resolved by dataset title, but the JSON shape differs.

**Which detectors use those datasets?**
D23 draws on NADAC drug acquisition cost data, which appears weekly as `download.medicaid.gov/data/nadac-…-<MM-DD-YYYY>.csv`. D16 draws on State Drug Utilization Data, an annual dataset organized per state × NDC × quarter.

**Can T-MSIS TAF be downloaded as a Medicaid claims benchmark?**
It cannot be fetched publicly, because it is gated by a DUA (data use agreement) through ResDAC. The quality metrics in the DQ Atlas are public.

**Where do the claims themselves come from?**
They come from the payer. The `claims`, `claim_lines`, `claim_dx`, `members`, `enrollment` and `inpatient_stays` tables originate in the customer's claims system or 834 feeds, and `LOAD-CLAIMS.md` explains how to map them into `corpus.duckdb`. Public reference data never stands in for them.